**Cost-cutting idea: let a bigger model plan, then have Claude Haiku 5.5 execute in the same conversation. Which planners' reasoning survives the handoff?**

Claude Haiku 5.5 reads thinking blocks from Claude Sonnet 5, Claude Opus 4.8, Claude Haiku 4.5 and earlier models, so a plan reasoned out by one of those carries over. It doesn't read blocks from Claude Opus 5, Claude Opus 5.5, Claude Sonnet 5.5, or any Claude Fable or Claude Mythos model.

With one of those as the planner, the API drops the thinking for that request under the reason `model_binding_mismatch`, and Claude Haiku 5.5 works without it. No error will alert you: the response is a 200 whether `prefix_mismatch_behavior` is `"error"` or `"drop_block"`, since that setting governs history edits rather than model switches.